**I've got my key ready for the Claude chat project usage endpoint, and I was going to tack it onto the URL as a query parameter. Is that how it's done?**

No, put it in a header. The reference request for Get Chat Project Usage (`GET /v1/organizations/analytics/apps/chat/projects`, part of the beta organization analytics API) sends the key as a bearer token in `Authorization`:

```bash
curl https://api.anthropic.com/v1/organizations/analytics/apps/chat/projects \
    -H 'anthropic-version: 2026-10-21' \
    -H "Authorization: Bearer $ANTHROPIC_API_KEY"
```

The query parameters cover dates, filters, grouping, sorting and paging, and none of them is for credentials. Check which key you are holding, too: it needs the `read:analytics` scope. The endpoint is available to organizations on a Claude Enterprise plan.